**Q: If I list only `"anthropic"` in `allowedProviders`, does that force developers to sign in to our organization in Claude Code?**

Not by itself. The `"anthropic"` value permits the Anthropic API on Anthropic's own host, and it accepts three ways of getting there: a claude.ai sign-in, a Console sign-in, or an API key. It controls which service the machine reaches, and leaves the sign-in open.

To restrict the sign-in too, combine it with `forceLoginMethod` or `forceLoginOrgUUID`. Be aware that those two keys block `ANTHROPIC_API_KEY`, `ANTHROPIC_AUTH_TOKEN`, and `apiKeyHelper` credentials. `allowedProviders` is a managed setting that needs Claude Code v2.1.285 or later.